Seeing **One-time sign-in codes** displayed as off isn't enough for a Claude Enterprise organization that wants it to stay off beyond January 19, 2027. On that date the setting, which lets Claude find sign-in codes in users' connected apps, becomes on by default where available. To opt out, the organization opens **Organization settings > Capabilities** before January 18, finds the setting, and clicks **Keep disabled**.